**Why a review request to Claude didn't start**

When a comment asking Claude for a review does nothing, several causes are possible. The comment may sit inline on a diff line instead of at the top level of the GitHub pull request, or other text may come before `@claude review`. The commenter may lack write access to the repository, or the pull request may be a draft or no longer open. A request can also be waiting in the queue for a running review to finish. These rules govern manual triggering in Code Review for Claude Code, on Team and Enterprise plans without zero data retention.